Monthly training recaps for a running club are written by Claude on the first of the month and emailed days later. For each member, Claude calls one tool for logged runs, another for race results and a third for goals, then writes the recap.

Nobody is waiting on these responses, which makes them a job for the Claude Batch API. The tool loop can be flattened if necessary: the club's code fetches the runs, results and goals in advance and places them in the prompt, so each recap becomes a single batch request.

Two conditions rule this out. A member tapping "recap my week" in the app is waiting, so that request does not belong in a batch. Flattening is also a poor fit when it changes how the model reasons, such as when Claude chooses its next lookup from what the last one returned.